A row in Anthropic's Claude model status table that reads "N/A" under Deprecated and "Not sooner than June 30, 2027" under the tentative retirement date belongs to `claude-sonnet-5`. That pairing, no deprecation date plus a "Not sooner than" date, is how the table presents models that are fully supported and recommended for use. Those are the models Anthropic tells developers to move workloads to when they want the highest level of support and reliability, and their lifecycle state is called Active.